**After a timeout on the Linked billing token call, how can I tell whether Claude ever received my authorization code?**

Send the same code again and read the result. The code works only once, yet a retry after a timeout does no harm, and its outcome separates the two cases. Success means the first attempt never reached `auth.claude.com`; this works as long as you retry within the code's 5-minute lifetime, and you store the response as usual. An `invalid_grant` reply is what you get when the first attempt did arrive, and the retry changes nothing. In that second case, go on to check whether the customer is linked. This behavior is part of Linked billing in the Claude Platform OAuth beta.